An Outcomes rubric in Claude Managed Agents (beta) tells the grader agent what "done" means and how to verify it. It works when its criteria draw lines the grader can check. In the Claude Cookbook's example on EV fast-charging economics (default model `claude-sonnet-5-5`), those lines included "a $/kW figure or a % of operating cost" and "the SEC filing itself, not a press release". The task's own wording, "cover demand charges" and "named-operator economics", was loose enough that both flawed drafts would have passed.